**Creating or reordering a product roadmap**

A team may organize its product roadmap as Now/Next/Later, group it by quarterly themes, or align it with OKRs (objectives and key results). All three layouts, along with dependency mapping, are supported by the roadmap planning feature of Anthropic's Product Management plugin. Whether the need is to build a roadmap, revise it, or change its priorities, the slash command to run is `/roadmap-update`.